**Turned on EFS five minutes ago. Access Transparency recording yet?**

Possibly not. Enabling Enterprise Frontier Safeguards (EFS) for a workspace automatically turns on Access Transparency for it, but recording begins within 2 hours of that moment. Five minutes in, you can't assume it has started.

Keep this start-up window separate from a second delay. Access Transparency reports each time someone at Anthropic views your data as an `anthropic_access` event in the Compliance API Activity Feed, and an individual event can arrive up to 2 business days after the access it records. The 2 hours describes when recording starts, and the 2 business days describes how late an event can show up.